**Removing a host from `sshHostAllowlist` in Claude Desktop**

`sshHostAllowlist` names the hosts that Claude Desktop's SSH remote sessions may reach. After a device applies a list that drops a host, the app blocks new sessions and connections there. Within minutes it also ends the sessions and terminals running on that host and discards unsent messages. Re-adding the host restores none of them, and `[]` ends them on every host. Releases before 19.28495.1 leave a running session alone. Nothing is ended when the app can't be sure of the list, and work on a host continues if the device was disconnected from it at that moment.